**Which string selects context editing in Python?**

The beta name for context editing on the Claude API does not contain the word "editing", so it has to be copied exactly. In the Claude Python SDK, a developer creates the client, calls the messages method under `client.beta`, and supplies the name in a list:

```python
client = Anthropic()

response = client.beta.messages.create(
    model="claude-opus-5-6",
    max_tokens=1024,
    messages=[{"role": "user", "content": "Summarize this meeting."}],
    betas=["context-management-2025-06-27"],
)
```

Here the model is `claude-opus-5-6`, and the context editing beta is selected by `context-management-2025-06-27` in `betas`.